**Where to put a proxy-authorization flag when an orchestrator starts the runners**

When runners in a Claude Code self-hosted environment are launched by an orchestrator and must send a `Proxy-Authorization` header to an egress proxy, give every individual runner its own `--proxy-authorization-command` or `--proxy-authorization-file` flag (Claude Code v2.1.238 or later). Setting either flag, or either flag's environment variable, on the orchestrator itself results in a refusal to start, since the `self-hosted-runner orchestrator` subcommand accepts none of them. Team and Enterprise plans have self-hosted environments in public beta.